**Do I need a newer beta header to keep `computer_20251124` working on Claude Fable 5.2 over the Claude API?**

The fix is a different tool declaration. On Claude Fable 5.2, a `tools` entry whose type is `computer_20251124` gets a 400 error on every platform but one, Amazon Bedrock, so the Claude API rejects it. Claude Fable 5 accepted that entry when its beta header was sent, which is why the same request worked before you changed models.

Replace the entry with the computer use toolset, `computer_toolset_20260801`. If you run Claude Fable 5.2 on several platforms, a passing test on Amazon Bedrock tells you nothing about the others, because Bedrock is the only place where the older tool type avoids the 400.